A lab technician inherits results from a departed colleague, and the only thing left from one instrument run is a PDF report full of tables. The team wants those numbers in the same standard format as everything else.

Anthropic's instrument-data-to-allotrope skill, part of the bio-research plugin, covers this case with Tier 3 of its parsing strategy. For PDF-only files, it extracts the tables with pdfplumber and then applies Tier 2 parsing, the flexible fallback that uses column name fuzzy matching, unit extraction from headers and metadata extraction from file structure. pdfplumber is among the skill's install requirements:

```bash
pip install allotropy pandas openpyxl pdfplumber --break-system-packages
```

Because the extracted tables go through Tier 2, that tier's limits apply to the technician's data: a simplified Allotrope Simple Model (ASM) structure, no `calculated-data-aggregate-document` for derived values, and no full traceability.